Listing, archiving or deleting a Claude Managed Agents memory store, for example with `DELETE /v1/memory_stores/{memory_store_id}`, is a beta operation that needs a beta header. A memory store holds information that an agent keeps between sessions. On the Claude API, on Claude Platform on AWS and on Claude Models on Google Cloud (Anthropic managed), the header for these calls is `agent-memory-2026-07-22`. Amazon Bedrock doesn't use that value.